A ski resort's slope-report server runs on a small machine, and its operator wants at most four threads handling Claude's incoming text.

By default, the Anthropic Java SDK runs async streaming on a per-client cached thread pool, and that executor can be swapped at two levels. For one call, with `params` as the request's `MessageCreateParams`:

```java
Executor executor = Executors.newFixedThreadPool(4);
client.async().messages().createStreaming(params).subscribe(
    chunk -> IO.println(chunk), executor
);
```

For every stream on the client:

```java
AnthropicClient client = AnthropicOkHttpClient.builder()
    .fromEnv()
    .streamHandlerExecutor(Executors.newFixedThreadPool(4))
    .build();
```

A bounded pool given to `streamHandlerExecutor` must not also go to `completionExecutor`, the setting for the executor that starts async requests and processes their responses. Each async stream occupies a `streamHandlerExecutor` thread until it ends. With a shared pool of four, a few slope reports could take every thread and delay all of the client's other async calls.